**I picked one effort level in Claude Code, yet my hook logged a different one. I thought `effort.level` simply echoed my setting?**

It doesn't always echo your choice. The `effort` object in hook input carries a `level` of `"low"`, `"medium"`, `"high"`, `"xhigh"` or `"max"`, and when the model doesn't support the level you chose, `level` reports the level that actually ran. Check that first when the logged value and your setting disagree. The value can also come from a skill's, a subagent's or an `ultrathink` level.

Timing matters in the other direction too. After you change the level, the new one can show in `effort.level` before it starts, so a value seen just after a change doesn't prove the new level is already in use.